`BetaManagedAgentsUserToolConfirmationEventParams` is the Anthropic Java SDK event that answers a Claude Managed Agents tool call paused for the client's decision. It also matters after a reconnect. If the session's event history holds a call evaluated as `ask` with no confirmation and no result, that call is still waiting, and the client answers it as it would in the normal streaming loop.

```java
BiConsumer<String, Boolean> confirm = (toolUseId, allow) ->
    client.beta().sessions().events().send(session.id(), EventSendParams.builder()
        .addEvent(BetaManagedAgentsUserToolConfirmationEventParams.builder()
            .toolUseId(toolUseId)
            .result(allow
                ? BetaManagedAgentsUserToolConfirmationEventParams.Result.ALLOW
                : BetaManagedAgentsUserToolConfirmationEventParams.Result.DENY)
            .build())
        .build());
```

The class is part of the beta API.